**Letting users @-mention Google Drive or Box files in Claude Desktop**

An organization running a third-party (3P) deployment of Claude Desktop may want people to point at a Box or Google Drive file by typing @ in a chat or task on their own computer. Two things are needed: the service must be among the `managedMcpServers` entries, and a setting that starts out off must be `true`. One side effect is that text entered after @ reaches the service while the message is still unsent. The setting, introduced on 2026-12-31 with v20.12914.0, is `mcpFileMentionsEnabled`.